FDA clearance or approval has to come before deployment whenever an AI system fits the definition of a medical device, and software as a medical device (SaMD) falls within that rule. A life sciences organization may begin with AI applications that are not devices, yet its governance planning should still anticipate oversight later on. Both points are made in the Enterprise AI Transformation Guide for Life Sciences, published by Anthropic.